Two items are waiting in a privacy attorney's inbox at an online retailer: a vendor's contract on handling data, and a message from a customer asking what information the company holds about her.

Anthropic's Claude for Legal repository covers both through its privacy-legal plugin. For the contract, the attorney runs `/privacy-legal:dpa-review`, which reviews a DPA (data processing agreement) and auto-detects controller versus processor. For the customer's message, which is a DSAR (data subject access request), she runs `/privacy-legal:dsar-response`. That command walks through the DSAR in the steps verify, locate and assess, and drafts the response.

Neither output goes out unread. The Claude for Legal plugins produce drafts for attorney review, with explicit gates before anything is sent, so she verifies the response and takes professional responsibility for it.